**Our admins push Claude Code policy through MDM and have also configured a `policyHelper`. Will `resolveSettings()` in the TypeScript Agent SDK show me the same result a real session gets?**

Only in part. `resolveSettings()`, the alpha function that previews effective Claude Code settings without spawning the CLI, does read MDM sources. Those include the macOS plist and the Windows HKLM and HKCU registry hives.

What it skips is `policyHelper`, the subprocess your admin configured. `resolveSettings()` never executes it, and this is one of the ways its snapshot departs from what a live `query()` session applies. On a machine with a `policyHelper`, read the output as a preview that includes the MDM values but not the effect of running the helper. Because the function is alpha, its API may still change.